**Briefing: the Code with Claude session on Claude on AWS**

Anthropic's site, claude.com, lists a Code with Claude session about Claude on AWS. Its page address is `https://claude.com/code-with-claude/session/tyo-claude-on-aws-code-to-orchestration`.

*Length.* The stated time is 45 minutes, and that period covers all three activities below.

*What attendees are told they will do.* The description names three activities, in this order:

1. Stand up Claude Code in Amazon Bedrock, which means getting the tool set up and running there.
2. Teach Claude Code the conventions of the attendee's own team. CLAUDE.md is the means that the description names for this.
3. Turn everyday workflows into agent skills, which the description calls reusable.

*What attendees are told they will take away.* The description closes with a promise written in the future tense: "You'll leave with a working, team-tuned agentic dev environment on Bedrock." Here "dev environment" is short for development environment.

*How to read the claim.* The sentence about the outcome is the session description's own statement of what the 45 minutes are meant to produce. It is addressed to prospective attendees and is not a report of what anyone achieved. The description presents the attendee as the person doing the work in each of the three activities, and it places both the first activity and the final environment on Amazon Bedrock.